# Briefing for engineering leads: the single agent loop kit

**What it is.** Anthropic publishes the single agent loop kit on GitHub as anthropics/single-agent-loop-kit, licensed under Apache-2.0. It is a starter kit for teams whose system has a router or orchestrator in front of specialist subagents and who want to move toward one agent loop that loads skills and tools on demand.

**Support status.** The kit is a reference implementation. It is not maintained, and it is not accepting contributions.

**Background reading.** The claude.com article "Building agents: When to fold subagents into your main agent loop" is the piece that the kit was published as a companion to.

**Where people decide.** The kit's Claude Code skill, single-agent-loop, pauses at four fixed kinds of point: after its audit of the subagents, before any paid run, after the baseline score of the current system, and after each change. At every pause the engineer receives the findings, a recommendation and a single question. A token estimate is part of the check-in ahead of a paid run.

**Code for the target design.** Engineers can read and copy from `reference_loop/loop.py`, a small single agent loop. It shows parallel tool batches, skills on demand, tool search, budgets, a write gate and an optional verifier.

**Ownership afterwards.** To keep the consolidated agent healthy, the kit recommends dividing responsibility. Skills belong to the domain teams, each owning its own. The system prompt and the shared eval, which scores every change, belong to one small team.